An engineer building an internal admin dashboard for a car rental firm has just stored a billing key for Claude to use from Slack. He needs to decide what to save from the reply.

Creating a Claude Tag Bundle credential through the Claude Tag API (beta, Claude Enterprise organizations only) returns the credential without the secret:

```json
{
  "type": "bundle_credential",
  "id": "apc_01SvpyRQK3nN6eH9uhRA7n1q",
  "bundle_id": "capp_011CZkZjLP1cWxj5EtMmdgbq",
  "display_name": "Billing API",
  "allowed_hosts": ["billing.example.com"],
  "path_prefixes": [],
  "auth": {
    "type": "bearer",
    "headers": [{ "name": "Authorization" }]
  },
  "read_only": false,
  "last_used_at": null,
  "created_at": "2026-12-10T09:30:12Z",
  "updated_at": "2026-12-10T09:30:12Z"
}
```

The value to save is `id`, the `apc_` ID that later requests need. For a `bearer` credential, meaning a key or token sent in an HTTP header, `auth` shows the type and header names only. His dashboard can display the name, hosts, path prefixes, `read_only` flag and timestamps, but it can't recover the key from this object.